**Q: Passing `-e MCP_INSPECTOR_SECRET_KEY=…` to the MCP Inspector container looks like the simplest option. Any reason not to?**

There is one. A key passed with `-e MCP_INSPECTOR_SECRET_KEY=…` can be read by anyone who can run `docker inspect` or `docker exec`. That key protects `secrets.json`, the file where the MCP Inspector stores secrets on a mounted volume, so hand it over as a file instead. Mount the key file read-only and name its path in `MCP_INSPECTOR_SECRET_KEY_FILE` by adding these flags to `docker run`:

```bash
-v "$HOME/.config/mcp-inspector/secret-key:/run/secrets/mcp_inspector_secret_key:ro" \
-e MCP_INSPECTOR_SECRET_KEY_FILE=/run/secrets/mcp_inspector_secret_key
```

Supply the same key on every run. Also set only one of the two variables: when both are set, the Inspector refuses to read or write the secrets file.